**Asking Claude for five varied Amazon search terms**

Five very diverse keywords, suited to an Amazon product search and derived from the user's question, are what the Claude Cookbook recipe "Retrieval-augmented generation using Pinecone" requests from claude-2.1. The requested format is a JSON object whose single property, "keywords", holds a list of strings, reinforced by the sentence "Only output valid JSON." In this Python recipe from February 18, 2024, the function that assembles those instructions is `create_keyword_prompt`.

```python
def create_keyword_prompt(question):
    return f"""\n\nHuman: Given a question, generate a list of 5 very diverse search keywords that can be used to search for products on Amazon.
The question is: {question}
Output your keywords as a JSON that has one property "keywords" that is a list of strings. Only output valid JSON.\n\nAssistant:{{"""
```